**Troubleshooting: Update Plugin refuses a version because of its content scan**

*Applies to:* `POST /v1/organizations/plugins/{plugin_id}` in the Claude Plugins API (Claude Enterprise organizations only), when the organization has content scanning enabled. This endpoint chooses which stored version of an organization-owned Plugin is served to members and pins it, which cannot currently be undone.

*First step:* read the HTTP status, then `error.details.error_code` in the response body, which is where the endpoint reports its specific errors.

**409 with `scan_pending`.** The version named in `served_version_id` has a `content_scan.status` of `processing`, so its scan is still running. Wait for the scan to finish and send the request again.

**400 with `scan_failed`.** The version did not pass its scan and cannot be served. Three conditions produce this code: a `content_scan.status` of `errored`, a `content_scan.assessment` of `fail`, or an assessment of `unknown`. An assessment of `warn` is not among them, and such a version is accepted.

**503.** The scan outcome could not be read at the moment of the request. This failure is retryable and is returned in place of a scan verdict.

**A different code.** The endpoint's other specific codes are `cmek_key_disabled` and `cmek_key_network_blocked` (both 400), `sandbox_egress_restricted` (403) and `skill_name_taken` (409). Because 400 and 409 each cover more than one code, the status alone does not show that the scan is the cause. The general HTTP errors can also be returned.